The operator service account is the identity your back end authenticates as when it bills a customer through Claude Platform OAuth (beta). It is one instance of a service account, which means a non-human account in your Claude organization, the organization account your company holds with Anthropic. The operator service account is associated with your app.